**Audience of the `data-consolidate` report**

The `data-consolidate` skill in Anthropic's Claude for Manufacturing plugin instructs Claude: "Write it for a plant person, not an engineer." The instruction applies to the data quality report, the HTML page explaining which records failed to join across the plant's systems. A quality manager or a supervisor has to be able to read it and know what to go fix, in their own vocabulary. According to the skill, a report that reads like a diff has failed.